Amara is designing a database table that mirrors her company's project labels from Claude. She needs one column for an identifier and another for the readable name that she will match against project records, and she is unsure which response field goes where.

In the Claude Admin API for project tags, List Project Tag Keys (`GET /v1/organizations/apps/project_tag_keys`) returns each tag key as a `BetaProjectTagKey` object. Three fields settle her design:

- `id` is the ID of the tag key, prefixed `tkey_`. It fills the identifier column.
- `key` is the key's name, as it appears in a project's `tags`. It is the value to match against projects.
- `type` is the object type and is always `project_tag_key`, so it is the same in every row.

This API is in beta for eligible Claude Enterprise organizations, and requests need the header `anthropic-beta: ce-project-tags-2026-10-09`.